# How to set up the prompt and tools for a pull request review with Claude Code Action

Claude Code Action is a GitHub action that lets Claude answer questions and implement code changes on pull requests and issues. Its solutions guide (docs/solutions.md in anthropics/claude-code-action) gives tips that apply to every workflow.

**Step 1: Open the prompt with GitHub context.** The guide advises always starting the `prompt` input with a `REPO` line and a `PR NUMBER` line. The task instructions come after them.

**Step 2: Grant the tools the task needs.** Four permissions are listed as common:

- `Bash(gh pr comment:*)` covers PR comments.
- `mcp__github_inline_comment__create_inline_comment` covers inline comments, which highlight specific code issues.
- `Read,Write,Edit` covers file operations.
- `Bash(git:*)` covers Git operations.

The guide's examples pass such permissions through `--allowedTools` in `claude_args`.

**Step 3: Say when inline comments should post.** A call to the inline comment tool that carries `confirmed: true` posts its comment immediately, so the prompt below names that argument.

```yaml
- uses: anthropics/claude-code-action@v1
  with:
    anthropic_api_key: ${{ secrets.ANTHROPIC_API_KEY }}
    prompt: |
      REPO: ${{ github.repository }}
      PR NUMBER: ${{ github.event.pull_request.number }}

      Use `gh pr comment` for top-level feedback.
      Use `mcp__github_inline_comment__create_inline_comment` (with `confirmed: true`) to highlight specific code issues.
    claude_args: |
      --allowedTools "mcp__github_inline_comment__create_inline_comment,Bash(gh pr comment:*)"
```

This step grants only the two commenting permissions. The guide's documentation sync example, which edits files and commits them to the PR branch, instead uses `--allowedTools "Read,Write,Edit,Bash(git:*)"`.